**My script reads Claude's answer as JSON, and the next step crashes whenever a field is missing. Does the Claude API have something built in for this?**

Yes, the feature is called structured outputs. It makes Claude's responses follow a specific schema, which is a description of the fields and types you expect, so your code can parse them. It targets the failure you describe: when code parses Claude's answer, a single missing field can break whatever comes next.

Suppose your script needs a name and an email address from a sales email. You describe those two fields, send that description with the request in `output_config.format`, and Claude answers with JSON containing those fields. A mismatch is still possible in rare cases.